**Worked example: following a draft through Claude Code Review**

Priya has write permission on a GitHub repository where her Claude organization has enabled Claude Code Review, the managed pull request review service. The repository is set to **Manual**, the mode in which reviews are requested by comment. She opens a draft pull request that rewrites a date parser.

**Monday.** She wants early feedback without marking the work ready. Comment commands run on drafts, so she posts a new top-level comment:

```text
@claude review always
```

This command starts a review and subscribes the pull request to push-triggered reviews. The review runs and posts its findings as inline comments.

**Tuesday.** Priya pushes two fixes and no review starts. Nothing is broken: on a draft, the subscription created by `@claude review always` waits until the pull request is marked ready for review. A plain `@claude review` comment would have given her another review on the draft.

**Wednesday.** She marks the pull request ready, and the subscription takes effect. Her next push changes the parser's error handling, and a review starts without a comment.

That review is shorter than Monday's. A later review that starts on its own focuses on the changes since the previous review and posts fewer nits (minor issues worth fixing) and pre-existing findings (bugs that were in the codebase before the pull request). To learn whether anything was held back, Priya reads the review body and looks for a sentence that counts omitted findings. She finds one ending "found and not posted", which is the wording for nits and pre-existing findings.

Since she wants to see those before merging, she comments `@claude review`, and the new review covers the entire pull request.